**What's actually in the brief status update letter from the legal-clinic client-letter skill?**

Very little. In the legal-clinic plugin of Anthropic's claude-for-legal repository, the client-letter skill's template has one line on what happened, one "What's next" line, a reassurance that nothing is needed from the client now, and a student sign-off:

```markdown
Dear [Client],

Quick update: [one-line what happened — "We filed your answer with the court
on [date]" / "We sent the demand letter to your landlord on [date]"].

**What's next:** [one line — "We're waiting for their response" / "The court
will schedule a hearing and let us know the date"].

You don't need to do anything right now. We'll let you know when we do.

[Student name]
Law Student, Certified Legal Intern
Under the supervision of [Supervising Attorney]
[Clinic name] | [phone] | [hours]
```